After bumping the TypeScript SDK to 0.122.0, the build for a restaurant ordering system fails. A helper that handles the pointer telling Claude which instruction folder to load is annotated `BetaSkill`, and the compiler says the fields no longer line up.

The folder is an Agent Skill, and the pointer is the container Skill reference used with Messages. On SDK releases that stopped sending the `skills-2025-10-02` header, the beta Messages types rename that reference from `BetaSkill` to `BetaContainerSkill`. Its fields are unchanged: `type`, `skill_id` and `version`. The name `BetaSkill` now belongs to the Skill resource itself.

The fix is to change the helper's annotation to `BetaContainerSkill`. The new pairing mirrors the non-beta types, where `Skill` is the resource and `ContainerSkill` is the reference.